Client tools, the tools whose results a developer's application returns in `tool_result` blocks, change the timing of the Claude API's code execution tool when both are called together. If Claude calls a client tool and code execution in the same turn, the API response includes the code execution call but leaves out its result. The developer then sends `tool_result` blocks for the client tools, and a later response delivers the code execution result. No `tool_result` block is needed for the code execution call itself, since the API runs it server-side.